Updating an order, making an exchange, and finding the relevant user manual are three tasks that an e-commerce chat assistant built with Claude can help customers with, according to an example Anthropic gave on September 28, 2023. Anthropic contrasted these tasks with just querying product inventory. The example showed what Claude could do as an agent through Agents for Amazon Bedrock, a feature that was available in preview at that time.